**Why a generic resend loop does little for Claude API refusals**

Resending whatever didn't produce an answer is a poor match for a 200 response with `stop_reason: "refusal"`. The Claude API usually refuses an identical request on the same model again, and a longer conversation that still includes the declined turn usually fares no better. Agent systems add a counting issue: a lone message from the user can lead to refusals for the agent and for its subagents. That is the reason to set the retry budget per request.